**`context-1m-2025-08-07` and 1 hour TTL cache control**

`context-1m-2025-08-07` is a beta value that the Anthropic Go SDK (`anthropic-sdk-go`) added in version 1.9.0, released 2025-08-12. The following release, version 1.10.0 on 2025-09-02, made cache control with a 1 hour TTL (time to live) generally available. The first of these additions was a beta, while the second was a move to general availability.